A data engineer named Tomás hands Claude Code a messy refactor from a script. He can't predict which commands the work will need, so writing an allow list in advance feels like guessing, and he won't be at his keyboard to judge each step himself.

For a non-interactive `claude -p` run, the `auto` permission mode fits. A permission mode sets the approval baseline for a whole session, and it is chosen with the `--permission-mode` flag. In `auto`, a classifier reviews most actions in place of the user, so Tomás doesn't have to name each tool up front:

```bash
claude -p "Refactor the ingestion scripts to share one config loader" --permission-mode auto
```

The classifier covers most actions, not all of them, so Tomás shouldn't assume that every possible call in the run goes through that review.